**We treat a file in our repo as the single source of truth for everything. Can Claude Tag Bundle repos work that way?**

Only partly. Keeping a version-controlled list of the GitHub repositories that Claude can use from Slack is a supported use of the Claude Tag API (beta, Claude Enterprise organizations only). What you can't do is make that file the sole writer. A Claude Tag Bundle's repository lists can't be locked, so people can edit them in claude.ai, even when you limit manual changes. The later change wins, whichever side made it.

This cuts both ways. A claude.ai edit after your push overrides your file, and your next update removes every repository missing from a list you send, including one added in claude.ai after you read the list. Refresh stored names from a new read before sending them.